Every Friday, an administrator at a research firm checks the remaining Claude balance by hand and, if it looks thin, emails accounting to send more money from the bank. He would like the top-up to happen by itself.

The feature he wants is auto-reload for credits. On a self-serve Claude Enterprise plan, usage is paid for with credits purchased upfront, and his firm pays by ACH bank transfer. Auto-reload isn't available with ACH payments, which is why he can't automate the routine as things stand. To set up auto-reload for credits, he can add a credit card to the organization's account. If the firm keeps buying credits through ACH, each purchase reaches the account only after the payment settles.